An agency account manager must estimate a batch of stills that will become vertical videos, and she needs to know the available sizes, shapes and prices.

The QuickDesign skill in the `quickdesign` plugin (anthropics/claude-plugins-community) lists four resolutions for Nano Banana 2, each with a cost multiplier: `0.5K` (1.5×), `1K` (2×), `2K` (3×, the default) and `4K` (4×). It gives the cost as `2 (base) × multiplier × num`, where `num` is the number of images. The aspect ratios are `1:1`, `9:16`, `16:9` and `4:5`, and the skill says to match the aspect of the downstream video, so a 9:16 video calls for a `9:16` still. For live figures, she can run the two QuickDesign CLI commands the skill provides:

```bash
quickdesign cost nano-banana-2 -r 2K --num 1
quickdesign image models | jq '.data[] | select(.slug=="nano-banana-2")'
```